**Timeline: Claude at Bristol Myers Squibb**

Anthropic's customer case study "Speeding up new medicine discovery" describes how the pharmaceutical company Bristol Myers Squibb (BMS) adopted Claude in stages. Only two of the stages carry dates.

**2023: first use.** BMS began working with Claude. It chose Anthropic's models for two qualities, their large context windows and their high-quality reasoning.

**May 2026: company-wide selection.** BMS picked Claude Enterprise as its AI platform for the whole company. The stated reasons were agentic capabilities, a security posture for regulated environments, and a rapid pace of innovation.

**First rollout: Claude Code.** The company's global developers and data scientists were the first group to receive Claude Code. They numbered more than 3,000 when the case study was written. Claude Code freed them from building and maintaining their own orchestration and agent infrastructure, so that they could focus on building new products.

**Planned expansion: Claude Cowork.** As Claude Code was adopted, BMS widened its rollout and planned to bring Claude Cowork to all of its 30,000+ employees. The case study's results list gives 30,000+, the entire workforce, as the number of employees with Claude access.

**Across the stages.** According to the case study, each model generation widened the scope of work that BMS entrusted to Claude. With Claude Opus (the case study gives no version number), the company's experts were treating Claude as a PhD-level advisor and thought partner.